Twenty-four tools appear on one recruiting plugin's page in the Claude marketplace on claude.com. Their names span eleven subjects: widgets, dashboards, saved reports, metrics, sequences, projects, tasks, openings, jobs, applications and people. Alphabetically, the list runs from `add_note_to_person` to `save_widget`. All 24 belong to the Gem MCP, which connects a user's Gem data with Claude.